Three numbers sit on Marguerite's notepad, each larger than the last. She leads a small tooling team and has just run the same CSV-to-JSON prompt in Claude Code three times, but the totals alone do not tell her whether the pricier runs were worth it.

Those runs used low, default and max effort, the Claude Code setting for how hard the model works on a prompt. The next step is to look at the output. Each run saved its own `csv_to_json.py` in its own folder (`effort-low`, `effort-default` and `effort-max`), so she opens the three scripts side by side.

All three should work as converters. What varies is how much got built, and that difference is what the additional tokens paid for. Reading the scripts next to the `/usage` totals lets her match each jump in tokens to the extra work it produced.